**Q: If I hit the ask button on a file in the Claude Code `/diff` pane, that file's changes stay attached to everything I send afterwards, don't they?**

No, it applies once. Pressing a file's ask button arms that file, and its hunks, the blocks of changed lines, are sent as context with your next prompt only. You might arm a file and then type a question about why it changed, and the hunks travel with that one message.

The button is not available everywhere in the pane. When you use the picker to view an earlier turn's edits instead of the working tree, the files from that past turn have no ask button.